**Q: I was under the impression that you have to pick either thinking or tools with Claude, never both. Is that right?**

No, thinking works with tool use on the Claude API. What you do need to know is that a tool loop has thinking rules of its own, and they fall into four areas. The first is which blocks you send back as the loop continues. The second is what happens with changes made during a turn. The third is how tool choice relates to thinking, and the fourth is where thinking appears. All four are laid out in the Claude Platform reference on thinking with tool use, which is the place to read before combining the two features in one loop.